**Q: Our PHP config has a hand-maintained table of context window sizes for each Claude model we call. An old colleague said that was the only option. Still true?**

You can get the figure from the Claude API instead. In the PHP SDK, `$client->models->retrieve($id)` fetches a single model by its ID, and the `maxInputTokens` property on the result is that model's context window.

```php
$model = $client->models->retrieve('claude-opus-5-6');
echo $model->maxInputTokens, "\n";
```

Note the property name, since it says `maxInputTokens` and doesn't use the words "context window". If you need the model IDs first, loop over `$client->models->list()->pagingEachItem()` and read `$model->id` from each item, because a plain `foreach` over the list result yields pages instead of models.